"If a well-funded incumbent copied your product today, would your users stay?" A startup needs a solid answer to that question, along with proven systematic growth and governance and compliance infrastructure good enough for the most demanding outside reviewers. Together these show a company that sustains itself while its founder steps further back from directly running daily operations. In "The Founder's Playbook: Building an AI-Native Startup," Anthropic treats this as the Scale stage's exit condition and calls it a threshold event, not one milestone.